Preparing a risk summary for her director, Shauna Gomez nearly wrote that Claude Code's automated command check lets 7 of every 100 dangerous actions through. That reading would be wrong. The 7% figure comes from Apollo Research's red-teaming of auto mode, the Claude Code setting in which a classifier screens each tool call. Across both the attack set Apollo shared with Anthropic and the held-out set Anthropic never saw, the classifier's miss rate fell from 12% to 7% after hardening. Anthropic cautions that these attacks are synthetic and adversarial by design, built to find where the classifier fails, and more malicious than anything Claude would do unprompted. It states that the 7% is measured against this set and should not be taken as the miss rate on real traffic.